# A handover conversation about Claude Code transcripts

Two engineers at a Claude Enterprise organization are handing over a tool that already reads chats through the Compliance API.

**Priya:** The next feature is Claude Code session content. Should I set up a telemetry pipeline?

**Tomás:** You have that option. OpenTelemetry-based alternatives exist for two products: Claude Code monitoring for Claude Code, and Cowork's OpenTelemetry logging for Cowork. For retrieving session content, though, Anthropic recommends the Compliance API.

**Priya:** What unit does the Compliance API give me?

**Tomás:** A session, meaning a single conversation with Claude. Its transcript holds the user's prompts, the assistant's responses, and the tool calls and tool results, in sequence.

**Priya:** Do I request another credential?

**Tomás:** No. The session endpoints need `read:compliance_user_data` on a Compliance Access Key. Our chat export runs on exactly that key and scope, which the file and project endpoints share too. You add no key, scope, setting, or client update.

**Priya:** Then every Claude Code session on a developer's laptop will show up?

**Tomás:** Only under certain conditions. Capture of local sessions, the ones on users' machines, is tied to the Compliance API being enabled for our organization, and it applies while the user is signed in with a Claude Enterprise account.

**Priya:** One developer authenticates with a Claude Console Developer API key.

**Tomás:** The session endpoints won't return those sessions. The same exclusion covers Claude Code run through a third-party cloud platform such as Amazon Bedrock, Claude Models on Google Cloud (Google managed), or Microsoft Foundry.